Getting a resumption token back when a long Messages API response stops at `max_tokens`, at the server timeout, or with `pause_turn` starts with opting in to the beta that provides it. On the Claude API, Claude Opus 4.8 and Claude 5 and later models support that beta, which is named Resumable Messages. Its one required beta header value is `resumption-2026-10-08`, and it goes in the `anthropic-beta` request header:

```
anthropic-beta: resumption-2026-10-08
```